**We just set `inference_geo: "us"` on one of our Claude services, and I'd like to check what that choice costs over the month. Do I have to log every request myself?**

Anthropic's Usage and Cost Analytics API already tracks usage and costs by inference geo, so use that for the breakdown. Inference geo is the data residency setting that decides where Claude's model inference runs: `"us"` keeps it on US-based infrastructure, and `"global"`, the default, allows any available geography.

The split matters for spend. On Claude 4.6 and later models, US-only inference is priced at 1.1x the standard rate for input tokens, output tokens, cache writes and cache reads, while global routing stays at standard pricing. With the figures separated by geo, you can see how much of your traffic carries that multiplier.